A sales engineer's drafts to trial users run as one dense block, and he wants messages that people can skim and that he can send without rewriting. The body copy rules of the email-sequence skill match that need. The skill, part of the Marketing plugin in Anthropic's knowledge-work-plugins repository, asks Claude for a full draft that is ready to use. Each draft follows a clear hierarchy: hook, body, then CTA (call to action). Paragraphs are short, at most 2-3 sentences. Formatting is scannable, with bold key phrases where appropriate. Personalization tokens, which are placeholders for recipient details, appear where relevant; the skill's examples are first name, company name and product used. For his trial users, that could mean an opening addressed by first name that mentions the product they used.